**Getting a consistent snapshot of a full MCP list**

Some clients need the whole of a paginated list as one consistent snapshot, rather than a mix of pages cached at different times. Refreshing only the expired pages does not meet that need, since pages in the Model Context Protocol (MCP) are cached independently and the data may have shifted between fetches. The step that the 2026-07-28 specification recommends (SHOULD) for such a client is to start over from the first page, which means issuing the list request with the `cursor` parameter omitted.